With `managed-mcp.json` deployed, running `claude --chrome` makes Claude Code exit at startup for a user otherwise able to run Claude in Chrome, with this message:

```
Claude in Chrome is blocked by your organization's managed MCP configuration (managed-mcp.json). An administrator can allow it with allowClaudeInChromeWithManagedMcp in device policy.
```

Neither the user's own writable settings nor server-managed settings can lift the block. An administrator has to set `allowClaudeInChromeWithManagedMcp` on the device, in `managed-settings.json`, an MDM profile or the HKLM registry, so the built-in server can run beside the managed set.